CONNECTORS.md is the file in Anthropic's GitHub repository anthropics/claude-for-legal that invites outside providers to contribute connectors to Claude for Legal, a suite of plugins for legal workflows. It addresses anyone who builds or operates a legal data source, research tool, CLM (contract lifecycle management system), DMS (document management system), eDiscovery platform or practice management system, and asks for their MCP (Model Context Protocol) connector. Its stated reason is that the plugins "are at their best when connected to authoritative sources."